# Troubleshooting: `claude --cloud` stops before Claude Code starts working

A Claude Code cloud session runs on cloud infrastructure rather than your own machine, and `claude --cloud` starts one from the terminal. Cloud sessions are available on Pro, Max, Ultra, and Team plans, and for Enterprise users whose seat includes Claude Code. A session runs in a cloud environment, which holds its network access level, environment variables, and setup script.

**First check: does your organization allow personal environments?**

If it has turned them off, choose an organization-shared environment or a self-hosted one. Otherwise, cloud session features create a default environment for you automatically when you have none.

**Message: "Could not create a cloud environment"**

Automatic creation of the default environment was attempted and failed. Open claude.ai/code and add an environment from the environment selector.

**Message: "No cloud environment available"**

Your Claude Code CLI predates automatic creation. The remedy matches the previous case: add an environment from the environment selector at claude.ai/code.

**Symptom: the setup script failed**

This is a different problem, because an environment exists and its setup script ran. The script exited with a non-zero status, which leads to one of two outcomes. Either the session failed to start, or it started without whatever the script failed to install. A session that did start is still usable, and you can keep working in it while you find the cause. After the fix, start a new session so that the script runs again. If the thing that failed to start was a run of a cloud scheduled task, click **Run now** on the task's detail page instead.